**Tracing one session across records in openshell-policy**

An auditor who wants to line up a Claude Managed Agents transcript with the network activity of its sandbox and the policy decisions behind it uses the session id as the key. In the openshell-policy reference in anthropics/claude-quickstarts, that id appears in sandbox labels, in `unmapped.managed_agents_session_id` on OCSF records, and in the ledger. The match works per session, and matching per tool call cannot yet be done. The policy side of the join, meaning dispatches, decisions, grants, promotions and shrinks with their proof results and policy digests, is stored in `state/ledger.jsonl`.